Returning citable content from a custom tool to the Claude Messages API involves nesting: the tool result contains a search result, which contains text. Python SDK users can write each layer with a typed param from `anthropic.types`. From the outside in, these are `ToolResultBlockParam`, `SearchResultBlockParam` and `TextBlockParam`, while the assistant's preceding tool call uses `ToolUseBlockParam` from the same module.

```python
from anthropic.types import SearchResultBlockParam, TextBlockParam, ToolResultBlockParam

text = TextBlockParam(type="text", text="The Enterprise plan has custom pricing.")
hit = SearchResultBlockParam(
    type="search_result",
    source="https://docs.company.com/pricing",
    title="Pricing Plans",
    content=[text],
    citations={"enabled": True},
)
block = ToolResultBlockParam(
    type="tool_result",
    tool_use_id="toolu_01A09q90qw90lq917835lq9",
    content=[hit],
)
```